**Collecting the final text of a tool conversation in Go**

A chat backend wants Claude's finished answer as strings, after any tool calls are done. The Anthropic Go SDK's beta tool runner delivers that answer as a message whose content is a slice of union values, so the program checks the error, loops over the blocks and picks out the text ones by concrete type:

```go
message, err := runner.RunToCompletion(context.Background())
if err != nil {
    log.Fatal(err)
}
var parts []string
for _, block := range message.Content {
    switch block := block.AsAny().(type) {
    case anthropic.BetaTextBlock:
        parts = append(parts, block.Text)
    }
}
```

The method is `RunToCompletion`, its result is a `*BetaMessage`, and the blocks are `BetaContentBlockUnion` values.